An install name for a new Claude Enterprise MCP tunnel stack, such as `mcp-tunnel-3`, stands in for `mcp-tunnel` throughout that install's steps and commands, both during setup and later. The substitution applies to the new install only. What the name labels depends on the tool:

| Tool | What takes the name |
| --- | --- |
| Helm | The release and the namespace |
| Argo CD | The Application and its namespace |
| Docker Compose | The deployment directory |